**A custom header that skips the OAuth requests**

Sunita added two custom headers to her MCP server's configuration: `X-Environment: staging` and a `Cookie`. Watching her server's logs during sign-in, she sees the first on the token exchange but not the second, and she assumes a bug.

The MCP Inspector is following fixed rules. It copies a server's custom `headers` onto OAuth requests (discovery, client registration, code exchange, refresh, revocation) only when they go to that server's own origin, with two limits:

- A header that the request already sets is never replaced.
- `Authorization`, `Cookie`, and the framing and content-negotiation headers are never copied.

Her `Cookie` falls under the second limit, so it will not appear on any OAuth request, and a custom `Authorization` header would be left off too. For routing OAuth traffic to the right tenant, she relies on `X-Environment`.